The live progress panel in a recipe-editing app keeps missing the first things its Claude agent does. The developer's code sends the editor's request and only afterwards starts listening for updates. The order of those two steps is the cause. In Claude Managed Agents, a session's event stream delivers only the events that occur after the stream opens, so anything that happened between sending and listening doesn't arrive on it. The fix is the stream-first pattern: open the stream, then send the `user.message` event while the stream is live. With the Python SDK, the send call goes inside the `with` block.

```python
with client.beta.sessions.events.stream(
    session_id=session.id,
) as stream:
    client.beta.sessions.events.send(
        session_id=session.id,
        events=[{"type": "user.message",
                 "content": [{"type": "text", "text": "Tidy the soup recipes"}]}],
    )
    for event in stream:
        ...  # process events
```